When a puzzle inside a playable ad proved too hard for players to finish, the system could detect the problem and come up with simplifications for the ad's next iteration on its own. Anthropic's case study presented this as an early step toward a fully autonomous user acquisition agent linking ad creation with performance data and player-engagement signals, which Sett was developing, with some components already in production.